**Which specific error codes can I get when downloading Message Batch results from the Claude API?**

Retrieve Message Batch results, `GET /v1/messages/batches/{message_batch_id}/results`, is the endpoint that streams a batch's results as a `.jsonl` file. It has three listed error codes of its own:

- `claude_code_key_creator_not_member`
- `cmek_key_disabled`
- `organization_on_hold`

All three come with HTTP status 400, so the status line can't tell you which of them occurred. To distinguish them, read `error.details.error_code` in the response body, which holds the code. Keep in mind that these three are not every possible failure. The results endpoint, like any Claude API method, can also return the general HTTP errors.